**Which products gain from a shorter prompt on the Claude API**

A voice product that cannot tolerate long silences is measured by how soon the first token arrives, known as time to first token (TTFT), while a chat agent may be measured by total seconds per task. The Claude Cookbook's latency baseline (November 2, 2026, Opus 5.5 at medium effort) put its phone line at a 0.70-second p90 TTFT and its chat agent at a 6.1-second p50 per task. Most of the chat agent's wait went to output generation, so input size mattered little there. For the near-real-time case, prompt trimming is the lever that can make a significant difference.